**Q: Did Claude Sonnet 5.6 stop narrating between tool calls? On Claude Haiku 5.5 our app displayed whole paragraphs of "here's what I'm doing next."**

The updates moved to a different block type. Claude Haiku 5.5 returns progress updates in `text` blocks, as do Claude Sonnet 5, Sonnet 4.6, Sonnet 4.5, Sonnet 4 and Haiku 4.5. On Claude Sonnet 5.6, an update that runs longer than a sentence or two arrives in a `thinking` block, and those blocks carry no text by default, so your interface has nothing to show. An interface that displayed updates on Claude Sonnet 5.5 through the `between_tools` thinking type loses them as well.

Setting `display` in the thinking configuration to `"summarized"`, or to `"updates"` with the `thinking-display-updates-2026-08-18` beta header, brings text back.